**`media_stripped` in preserved thinking**

`media_stripped` (kind `blocks_removed` or `blocks_modified`) is the Claude API's diagnosis when images or documents in earlier turns were dropped, downsized or replaced by a placeholder, typically by a client media cap. Such changes fail the prefix check, which needs the conversation before a replayed `thinking` block to match what was originally sent. Two practices avoid it. Downscale at ingestion, before the media is first sent. Return images inside the `tool_result` of the tool that produced them, so that server-side context editing can clear them.